**Q: I'm building a small Zoom RTMS project that muxes audio and video live, and sync matters. One media socket for everything should be a fair choice here, right?**

It is. What you describe is Unified Mode, where a single media WebSocket carries all media types while the signaling WebSocket still handles control alongside it. The Zoom plugin's RTMS reference in anthropics/knowledge-work-plugins names two cases for it, and your project matches both: real-time audio+video muxing where sync matters, and small projects that want a simpler implementation. Its general recommendation is Split Mode, which gives each media type its own dedicated WebSocket so that each can reconnect independently.